**Two sign-ins, one set of model rules**

A developer who has already signed in to a company's Claude apps gateway from the Claude Code CLI still has to sign in again in the desktop app, and the reverse also holds. The step looks familiar, since it is the same browser SSO through the gateway's identity provider, and the models available follow the same per-group rules. After sign-in, configuration comes from the gateway. This is how Claude Desktop behaves when connected to a gateway server running Claude Code v2.1.203 or later, with the user's policy opted in.